A nightly bookkeeping job interrupts its Claude Managed Agents session when the run takes too long. The developer then sleeps for a fixed number of seconds and hopes the agent has wound down before the script moves on.

The event stream removes the guesswork. After sending `user.interrupt`, drain the stream until the session terminates, or until it goes idle with a `stop_reason.type` other than `requires_action`. That value means the agent is still waiting on a client-side event, so it is no sign of being done. In the TypeScript SDK:

```ts
const stream = await client.beta.sessions.events.stream(session.id)

await client.beta.sessions.events.send(session.id, {
  events: [{ type: 'user.interrupt' }],
})

for await (const event of stream) {
  if (event.type === 'session.status_terminated') break
  if (
    event.type === 'session.status_idle' &&
    event.stop_reason.type !== 'requires_action'
  ) break
}
```

Once the loop exits, the job can verify the resulting state via `sessions.retrieve()`.